`blocked`, when set on a connector tool through device management, began taking effect without a restart in Claude Desktop v5.11492.0 (2026-11-12) for third-party (3P) deployments. Open sessions refuse the tool at the app's next configuration check, which runs every 10 minutes by default. The change covers connectors that the app itself connects to.